The `RELEASING.md` file for the validate-plugins GitHub Action, kept in the `anthropics/claude-plugins-community` repository, sets a rule for every repository that consumes the action. Consumers must pin it to a full commit SHA, not to `@main` and not to a tag. The reason given concerns mutable refs, meaning references whose target can change: with such a ref, anyone who can push to `anthropics/claude-plugins-community` can run arbitrary code in every consumer's CI.